Firewall logs at a brewery show a container contacting addresses that belong to Cloudflare. The developer who connected Claude to the private fermentation-tank MCP (Model Context Protocol) server expected Anthropic addresses and wonders whether something is misconfigured.

This is normal for MCP tunnels on Claude Platform, which are in research preview with access by request. The container is cloudflared, the tunnel connector, and it dials out to the tunnel edge, a set of Cloudflare edge servers. The expected destinations are:

- IP range `198.41.192.0/19`
- IP range `2606:4700:a0::/44`
- port 7844, over both TCP and UDP

Responsibility is split. Cloudflare operates the underlying network, while Anthropic provisions and controls the tunnel that runs over it. The developer can compare the logged addresses and port with this list, and the brewery's egress rules should allow both ranges on both protocols.